**An identity provider that refuses PKCE from the Claude apps gateway**

Unless configured otherwise, a Claude apps gateway attaches an S256 PKCE challenge to the OpenID Connect authorization request that starts a developer's sign-in. No setting is needed to get that behavior. There is a single reason to switch it off: the identity provider rejects PKCE for the confidential client that the gateway is registered as. For that case `gateway.yaml` offers `oidc.use_pkce`, which you change from its default of `true` to `false`.